A 429 Too Many Requests response from the Claude Enterprise Spend Limits API indicates that the organization has gone over its request allowance. Calls that list effective limits, set overrides, or approve and deny increase requests all draw on one budget, because the API's eight endpoints are counted together. That shared rate limit applies per organization and allows 60 requests per minute.